An administrator who wants a Claude Desktop policy to apply where Claude Code's managed settings would replace it should expect wider effects than SSH sessions alone. Any application launching Claude Code under those settings, such as Claude Desktop for local Code sessions, gets its allow rules and sandbox allowlists applied. The change in question is `"parentSettingsBehavior": "merge"`. Combined with `sandbox.failIfUnavailable` at `true` in those settings, it blocks sessions whose policy wants a sandbox on Windows and wherever else the sandbox can't start.